**Old reminders stay in the transcript**

A deployment agent on the Claude API needs a fresh note after each round of tool calls, such as how many steps remain. To keep the prompt cache, every note goes into the user message as a text block placed after the `tool_result` blocks, and no note is ever removed afterwards, so history only grows at the end.

```json
{"type": "text", "text": "Three steps remain."}
```

This replaces the cache-breaking habit called inject-then-delete.